`bedrock-mantle` identifies Claude in Amazon Bedrock, and its SDK client is not the one that calls Claude Managed Agents on Amazon Bedrock (beta). The SDK uses a different client for Claude Managed Agents. Two other things fail to carry over: the bearer tokens and the model IDs used for Claude in Amazon Bedrock don't work with Claude Managed Agents.